# Exercise: read the trace, pick the lever

A travel-planning agent built on the Claude API produces the trace below. Name a latency lever and a risk for each line before reading the answers.

- **A.** Many model calls, several of which fetch the user's saved preferences or page through results a few rows at a time.
- **B.** Gaps between calls while flight and hotel lookups run one by one.
- **C.** Three cities researched in sequence, none depending on another.
- **D.** A paragraph of narration before each tool call and a very long final itinerary.

## Answers

**A.** Prefetch the preferences, which the application already holds. Return more per call, move mechanical steps into code, or use programmatic tool calling. A prefetch may hold back the first visible output, and larger pages mean more input tokens.

**B.** Independent read-only lookups can run concurrently and begin as each finishes streaming. Cache repeated lookups and set timeouts. Async tools serve a custom tool that takes minutes, with care over handling its output safely. Watch out for the booking tool, which has side effects, and for calls that need an order. Near-instant tools aren't worth the work.

**C.** Run one subagent per city side by side, choosing model and effort for each. Cost may rise because each reads its own context, and simultaneous requests share no cache.

**D.** Remove the narration and give the itinerary a shape or use structured outputs. The shape might drop needed details, and shorter agent replies change what follows. Only afterwards consider faster generation: fast mode, which costs more, or another model. A model change is a migration, and a quicker model does not guarantee a quicker task. If the model is larger than the task needs, sweep model and effort together on the eval.